After creating a self-hosted environment for Claude Managed Agents and before starting the worker that executes its tools, open the environment's page in the Console and generate a key there. The resulting string looks like `sk-ant-oat01-...`. It is called the environment key, and the name under which you hand it to the worker process is `ANTHROPIC_ENVIRONMENT_KEY`.